If a field of your Java class is missing from the structured outputs schema sent to Claude, look at its access modifier first. Unless told otherwise, the Claude Java SDK picks up only members that are `public`, whether they are fields or getter methods, and skips anything with narrower visibility. To pull in a hidden member or drop a visible one, apply annotations from Jackson, the JSON library that the SDK uses: `@JsonProperty` adds a non-`public` member and `@JsonIgnore` removes a `public` one.